Midway through a long debugging session in her terminal, Yuki wants a second model to review Claude's approach. She doesn't remember which models she can choose, and she'd like the choice to carry over to tomorrow.

The `/advisor` command in Claude Code handles both needs. It sets the advisor, the model that Claude consults at key moments. Run without arguments, `/advisor` opens a picker that lists the available advisor models. She can also name one directly:

```
/advisor opus
```

Claude Code confirms with `Advisor set to` followed by the advisor model name. The selection is saved to `advisorModel` in her user settings and persists across sessions, except in certain cases where it applies to the current session only. Her main model must support the advisor, which is deprecated and turns off in January 2027.